**Off-peak hours for daily debugging runs**

Off-peak hours are a time worth considering when a team decides when Claude should review production errors. The Claude with Amazon Bedrock course lists this timing among its implementation considerations, next to CloudWatch permissions, error limits, deduplication and repository write permissions. The job being scheduled is the automated debugging workflow, the daily GitHub Action that delegates debugging to Claude.